A museum's audio-guide team has written a parser and a runbook for Anthropic's misuse reports but has never received one. A developer proposes typing something dangerous into the guide's chat to see whether the pipeline fires.

There is a more direct route. In Enterprise Frontier Safeguards (beta), these reports are Safety Cases, and Anthropic expects them to be rare for most organizations, so a long silence is unsurprising. To try the process ahead of a real one, ask the organization's Anthropic account team whether a test Safety Case is available for the organization. It is a question to put to the account team, and availability isn't guaranteed.

If a test Safety Case is offered, the team has something on which to exercise its parser and runbook before a real 7-calendar-day response deadline applies.